**Questions and answers: output length and thinking on the Claude API**

*Will Claude write a shorter answer if I lower `max_tokens`?*
No Claude API model sees that parameter. It is a backstop on response length, and reaching it ends the response mid-thought with `stop_reason: "max_tokens"`.

*What should my application do with such a response?*
Count it as a failed attempt. Retrying at the same cap is the wrong response to truncation.

*How do I get shorter answers, then?*
Describe the exact shape of the output in the prompt, and ideally include an example of it.

*What if the cost is in reasoning rather than the visible answer?*
Reasoning, also called thinking, is shortened with the effort parameter (`output_config.effort`) on models that expose it. Where thinking is always on, effort is the main control over thinking spend.

*Can I simply turn thinking off?*
Only after checking the target model, since some current Claude models return a 400 error for a `thinking` configuration that is disabled or budgeted.

*Why might a migration raise my output bill?*
If the workload ran without thinking and the new model has thinking always on, the same requests can bill more output tokens than before. Measure output spend again after the move, and compare effort levels against your evaluation.